Priya is writing a small script that pulls her company's Claude Code activity into a reporting database each morning, and she needs to know what the reply looks like before she writes the parser. The Claude API's Get Claude Code Usage Report endpoint, which returns a `BetaClaudeCodeUsageReport` object, gives daily aggregated metrics for one UTC day:

```bash
curl -G https://api.anthropic.com/v1/organizations/usage_report/claude_code \
    -H 'anthropic-version: 2026-10-21' \
    -H "Authorization: Bearer $ANTHROPIC_API_KEY" \
    -d 'starting_at=2026-07-01'
```

A 200 response is a JSON object, not a bare list. It has three top-level fields. `data` is the array of usage records. `has_more` is a boolean that is true when records remain beyond the current page. `next_page` is an opaque cursor string for the following page, or null when no pages are left. Priya's parser reads rows from `data` and uses the other two fields to decide whether to request more.